A code-review agent whose job description never mentions the web should run with web tools disabled in Claude Managed Agents, and so should an agent built for open-ended or general-purpose work; in that case, tell the user how to enable them. Only a job that, as described, requires the web justifies turning them on. The rest of the built-in toolset can stay enabled. In the Python SDK, the switch is a per-tool list named `configs` within the `agent_toolset_20260401` entry:

```python
"configs": [{"name": "web_fetch", "enabled": False}, {"name": "web_search", "enabled": False}]
```